**A PHP request that waits while the TypeScript version fails**

A team porting Claude code between languages can't count on the same failure for a non-streaming `max_tokens` above 21,333. In PHP, C#, Java and the CLI, for models in the Claude models list, nothing is raised and the request's timeout is what bounds it. Go and Rust give an error instead. The remaining three SDKs have named exceptions to catch: `ArgumentError` in Ruby, `ValueError` in Python, and `AnthropicError` in TypeScript.